Priya leads operations at a software startup. A colleague in support asks her whether an AI assistant hooked up to their billing system can only look things up, or whether it can also add a new record or change an existing one.

For the Zoho Billing MCP connector in the Claude marketplace, the answer is that it can make changes, on one condition. The listing states: "With the required permissions, it can create, update, and manage billing operations and records." So the connector is not limited to reading. Creating and updating are within its abilities, but they depend on the required permissions being in place. Priya can tell her colleague that changes to records such as customers, subscriptions, invoices, payments and plans are possible through natural-language requests, provided the connector has the permissions those operations require.